**Can Claude find a chat I archived?**

*I archived a chat a while back and want Claude to dig it up. Does it see archived stuff? This is Claude Desktop on third-party (3P).*

Yes, through its search of your other sessions, which Claude Desktop 19.56994.0 or later has. Claude can use the search in a chat or in a task, and it finds tasks, chats, and archived sessions. With it, Claude can also list your recent chats and tasks and read one.

The search keeps projects apart, so ask from the project that the chat belongs to, or from outside any project if the chat has none. It doesn't find runs of scheduled tasks, and it doesn't reach Code sessions.